A software agency hands a finished onboarding chatbot to its client, along with saved conversations. The client resumes them under its own, unlinked account. Requests succeed, yet the model appears to have lost its earlier reasoning.

The `thinking` blocks are tied to their origin. Blocks from Claude Haiku 5.5, Claude Fable 5.2, Claude Mythos 5.2, Claude Opus 5.6 and Claude Sonnet 5.6 work only in the producing account or one linked to it.

For Claude Haiku 5.5, Claude Fable 5.2 and Claude Mythos 5.2, a block arriving from another account is dropped. On the Claude API and, where offered, Google Cloud Vertex AI, the preserved-thinking beta header surfaces the drop:

```
{"type": "thinking_dropped", "reason": "organization_binding_mismatch", "path": ...}
```

This concerns routing between accounts, so `prefix_mismatch_behavior`, the setting for edited histories, doesn't change it. Preserving the reasoning means continuing each conversation in its original account or a linked one.